A freelancer's workspace holds several client projects, each with its own toolchain and environment variables, which she manages in her own shell with direnv. When Claude Code moves from one project folder to another, she has to remind Claude to set things up again.

The `CwdChanged` hook in Claude Code takes over that reminder. It runs whenever a shell command in the main conversation changes the working directory, such as Claude running `cd`. Typical jobs for it are reloading environment variables, activating a project-specific toolchain, and running setup scripts automatically.

For tools like direnv, which manage environment per directory, `CwdChanged` pairs with the `FileChanged` hook. `CwdChanged` reacts to the move, and it can return `watchPaths`, an array of absolute paths, to set which files `FileChanged` watches. That array replaces the current dynamic watch list.